A gardening-advice service reaches nurseries through Claude's US multi-region and Global endpoints on Google Cloud. Its developer, Luis, wants his own encryption key and wonders whether two regions mean twice the key management.

Under Enterprise Frontier Safeguards (EFS, in beta), a single Cloud KMS key can serve several regions. He creates one key ring and one key, choosing a `LOCATION` that fits his company's data residency rules:

```bash
gcloud kms keyrings create KEY_RING \
  --project=KEY_PROJECT_ID --location=LOCATION

gcloud kms keys create KEY \
  --project=KEY_PROJECT_ID --keyring=KEY_RING --location=LOCATION \
  --purpose=encryption --protection-level=hsm
```

The part that does repeat is access. The EFS key service's grants are run for each region that the key serves, which for Luis means `us` and `global`. The key is optional and protects the encrypted records only, and disabling it stops end customers' requests.